An automation engineer reads the log of an unattended Claude Code `-p` run and finds this in an error result. The word "aborted" makes him think a helper task died:

```text
Agent aborted: auto mode classifier request refused by the safety safeguard in headless mode
```

The text comes from auto mode, whose classifier model evaluates actions. A separate API safety check blocked the classifier request because of earlier conversation content. In a non-interactive `-p` run with `permissions.denyInsteadOfPrompting` off, an action requested by a background subagent can fail with this error result, and the subagent keeps going.

Everywhere else, including interactive sessions and the main conversation of a `-p` run, Claude Code returns a denial to Claude, explaining that it isn't a judgment that the action is unsafe. Retrying with the same conversation content triggers the filter again.